**Code review: an outcome client for Claude Managed Agents (beta)**

The pull request under review runs a session with an outcome, meaning a rubric-graded task in which an agent revises its work until a grader returns a terminal result. Three changes are requested.

*1. The outcome is in the wrong place.* The Python setup passes the task as arguments to session creation:

```python
session = client.beta.sessions.create(
    agent=AGENT_ID,
    environment_id=ENVIRONMENT_ID,
    description="Build a DCF model for Costco in .xlsx",  # wrong
)
```

`outcome`, `rubric` and `description` are not fields of `sessions.create()`. An outcome always travels as a `user.define_outcome` event, so remove the argument and send the event.

*2. The drain loop exits too early.* The loop that consumes the event stream breaks on this condition:

```
event.type === 'span.outcome_evaluation_end'
```

That event marks the end of one grading pass, not necessarily the end of the work. When its result is `needs_revision`, the session is still running and the agent begins another iteration. Restore the normal idle-break gate, which outcomes do not change:

```
event.type === 'session.status_idle' && event.stop_reason?.type !== 'requires_action'
```

*3. The nudge timer should be deleted.* The client sends a `user.message` reading "keep going" at intervals. The agent already continues until the outcome is terminal, so the prompt serves no purpose. A mid-outcome `user.message` is permitted when it changes direction, and it is optional. The timer can also fail outright: a session paused at its budget (`budget_reached`) or waiting on the client (`stop_reason: requires_action`) accepts only settle events and answers a steering message with a 400. The exception is a session with async tools, which usually accepts a steering message at `requires_action`.